Ten months after her neuroscience lab got discounted AI seats, a department administrator asks what the bill will look like once the first year is over. She would like to avoid a surprise charge.

The promotional pricing on Anthropic's Claude Team plan for scientists, with Standard seats free and Premium seats at $15 per month, runs for 12 months from sign-up. After those 12 months, seats renew at the then-current price for this plan, meaning whatever the plan costs at the time of renewal. She therefore can't assume the promotional figures will carry into the second year.

Anthropic says it will notify admins before the renewal happens. The person to ask is whoever holds the admin role on the lab's plan, since the notice goes to them.